**Q: I've always kept graders binary, pass or fail. Why would I let an LLM judge in my Claude eval answer anything else?**

A binary choice forces a guess. An LLM judge, the second model that decides whether an answer is right, will sometimes be unsure, and with only `correct` and `incorrect` available it has to pick one of them anyway. Adding `unknown` as a third allowed verdict gives it a way out, an option to say that it can't tell. Of the three values, `unknown` matters most. Claude Academy's example eval for Meridian, a fictional engineering consultancy, builds it into the judge's JSON schema, where the `verdict` field accepts `correct`, `incorrect`, or `unknown`.